A small business owner applying for a loan wonders what it means for him if his lender checks applications with AI instead of waiting on staff. Anthropic's case study of Inscribe addresses end users like him. Inscribe's Claude-powered tools, called AI Risk Agents, automate fraud detection, document verification, and risk analysis for banks and fintechs. For end users, the case study says, this means faster application processing and potentially greater access to financial services; the access benefit is stated as potential. It also says that reducing manual review processes allows financial institutions to offer more cost-effective products and improved customer experiences.